A research software engineer reruns one structure predictor once on a well-known binding pair, gets almost zero, and suspects a bug, since the published table shows 0.85.

The table is Binder Gauntlet's PD-L1 back-test (`backtests.md`, Anthropic's anthropics/life-sciences repository), where each program ran five seeds and the best was kept. Several Protenix values for ipSAE, the interface confidence score, rested on only one or two seeds while the others gave near-zero confidence. Natural PD-1 had one seed at 0.85 and four at 0.01. Avelumab's single-chain variable region was placed on two seeds and one seed in its two orientations, and BMS-936559 in light–linker–heavy order on one seed. Both ESMFold2 configurations, fast and full, placed every binder they recognised on all five seeds. A fair comparison needs five Protenix seeds, not one.